To learn why External Storage failed verification in the Claude API, read `failed_checks` in the error details. External Storage is the beta resource for a bucket in an organization's own cloud account, and the array has a separate `BetaExternalStorageFailedCheck` entry per failed check. If the refused request was creating or updating a Workspace, the details also carry `field`, which identifies the request field at fault; its type is optional and allows null. The object holding these values, along with the code `storage_verification_failed`, is `BetaStorageVerificationFailedErrorDetails`:

```
BetaStorageVerificationFailedErrorDetails object
  error_code: "storage_verification_failed"
  failed_checks: array of BetaExternalStorageFailedCheck
  field: optional string or null
```